Claude Code tells Hannah, a QA tester, that a new version is out. She installed it with WinGet, so she runs the upgrade:

```powershell
winget upgrade Anthropic.ClaudeCode
```

It fails, even with Claude Code closed. She starts thinking about removing everything and installing from scratch.

Patience is the first thing to try. Claude Code has a known issue with package-manager installations (Homebrew, WinGet, apt, dnf, and apk): it may announce an update before the new version has become available in the package manager. The advice for a failed upgrade is to wait and try again later.

WinGet has a separate failure worth ruling out, which Hannah already did by closing the program: an upgrade may fail while Claude Code is running because Windows locks the executable.